The Nginx configuration in the Web SDK Embedding guide of the Zoom plugin for Claude sets the COOP (Cross-Origin-Opener-Policy) and COEP (Cross-Origin-Embedder-Policy) headers with two `add_header` directives. Both sit inside a `location /` block, and they serve cross-origin Zoom SDK embedding that uses SharedArrayBuffer.

```nginx
location / {
  add_header Cross-Origin-Opener-Policy same-origin;
  add_header Cross-Origin-Embedder-Policy require-corp;
}
```